A dog-walking marketplace wants its Python chat assistant to check conditions before suggesting a walk time. The developer fears that adding a lookup means giving up replies that appear word by word.

Streaming works with Claude tool use through the same Python SDK helper as plain text. Define a `tools` list and pass it to `client.messages.stream`:

```python
client = anthropic.Anthropic()

tools = [
    {
        "name": "get_weather",
        "description": "Get the current weather in a given location",
        "input_schema": {
            "type": "object",
            "properties": {
                "location": {
                    "type": "string",
                    "description": "The city and state, e.g. San Francisco, CA",
                }
            },
            "required": ["location"],
        },
    }
]

with client.messages.stream(
    model="claude-opus-5",
    max_tokens=1024,
    tools=tools,
    tool_choice={"type": "any"},
    messages=[
        {"role": "user", "content": "What is the weather like in San Francisco?"}
    ],
) as stream:
    for text in stream.text_stream:
        print(text, end="", flush=True)
```

The `input_schema` is an object with one required string property, `location`. This Claude Opus 5 request prints text as it arrives. Tool arguments stream as `input_json_delta` deltas, and the call should run only when the stop reason is `tool_use`.